# Support ticket: users sometimes see the previous answer twice

**Product area:** message threads on the Claude API (beta, header `message-threads-2026-08-12`), used through the PHP SDK's helper with `claude-sonnet-5-5`. A message thread holds a conversation on the server for a short time, so later turns upload only new messages.

**Reported symptom.** Occasionally a user sends a message and the chat window repeats the reply to their earlier message. On a brand-new conversation the window stays blank.

**Investigation.** The app streams each turn with `$thread->sendStream(...)` and afterwards displays `$thread->lastMessage()`. Logging the raw stream events showed `stop_reason: "refusal"` on every affected turn.

**Cause.** After a refusal, `lastMessage()` does not return the refused response. It still holds the response from the turn before, and on a first turn it holds nothing. The stream's events are where the refusal must be detected. Go and Java behave the same way:

| SDK | Stream the turn | Finished response | End the stream early |
| --- | --- | --- | --- |
| PHP | `$thread->sendStream(...)` | `$thread->lastMessage()` | `close()` |
| Java | `thread.sendStreaming(...)` | `thread.lastMessage()` | `close()` |
| Go | `thread.SendStreaming(ctx, params)` | `thread.LastMessage()` | `Close` |

**Fix.** The event loop now sets a flag when it sees the refusal and skips `lastMessage()` for that turn. Whenever the loop exits before the stream finishes, it calls `close()` so that the thread is free for the next turn.

**Added logging.** Each turn now records `$thread->previousMessageId()`, the response `id` that the next turn continues from, and `$thread->messages()`, the full conversation. The Java names are `thread.previousMessageId()` and `thread.messages()`; Go uses `thread.PreviousMessageID()` and `thread.Messages()`.